# One Project, Four Status Reports

This invented timeline applies the status and risk guidance of `stakeholder-update`, a skill in Anthropic's product-management plugin (repository anthropics/knowledge-work-plugins), to a checkout redesign.

**Week 1: Green (On Track).** Work matches the plan, nothing significant blocks it, and deadlines look safe. The product manager chooses Green because those conditions truly hold, since the skill says Green is not a default.

**Week 2: Yellow (At Risk).** A vendor misses a delivery. The skill calls for Yellow at the first sign of risk, because early flagging preserves options. The conditions fit: a risk has materialized, mitigation is underway with an uncertain result, and commitments may slip without intervention or scope adjustment. The manager records the reason, "Moved to Yellow because the vendor delivery is late," and follows the skill's five steps for communicating risk:

1. Risk and cause: the launch may slip because the vendor is late.
2. Impact: a two-week delay.
3. Likelihood (likely, possible or unlikely) with evidence: possible, because one delivery was already missed.
4. Mitigation: building against a stand-in component.
5. Ask: a call with the vendor's leadership by Friday.

**Week 4: Red (Off Track).** The stand-in fails and the manager has no options left, which is the skill's trigger for Red and escalation. The project is significantly behind, has a major blocker without clear mitigation, and will miss commitments unless scope is cut, resources are added or the timeline is extended. The skill warns against delaying Red until it is too late.

**Week 6: Green again.** Leadership cut the vendor-dependent feature, removing the risk, and the manager documents that reason. Had the problem only been paused, the skill would not permit a return to Green.